A newly hired litigation counsel has answered most of the setup questions for her legal assistant plugin but skipped two she could not answer yet. She wonders where her answers end up and what happens to the blanks.

In the litigation-legal plugin, from Anthropic's GitHub repository anthropics/claude-for-legal, the cold-start-interview skill tells Claude to write her answers into a practice profile, a plain text file in the plugin config:

```
~/.claude/plugins/config/claude-for-legal/litigation-legal/CLAUDE.md
```

Claude uses the template at `${CLAUDE_PLUGIN_ROOT}/CLAUDE.md` as the scaffold for the sections. Every section captured in the interview is filled in, each section she skipped is left marked `[PLACEHOLDER]`, and the footer is dated. The two unanswered sections therefore stay visible in the file, and she can edit it directly to complete them later.